Batch jobs at $4 input and $20 output per million tokens, and standard calls at $8 and $40, are the rates to enter in a cost estimate for the current Fable. Prompt caching adds three more lines: $10 for 5-minute writes, $16 for 1-hour writes and $0.20 for reads (0.025x input). Cache read prices differ by model, so $0.20 should not be assumed elsewhere. These figures belong to Claude Fable 5.2 (`claude-fable-5-2`), the lower-priced successor to Claude Fable 5.1.